A real-estate analytics company runs one long-lived Chromium process as root on a shared server. Every customer's research job passes through it, and the same disk holds the scratch files of Claude's other tools. The agent uses the browser toolset in the Claude Python SDK, a beta class that lets Claude (here `claude-sonnet-5-6`) navigate and read webpages through a driver.

Each session should get its own dedicated, minimal-privilege container or VM for the browser. Inside it, the browser runs as a non-root user, and the root filesystem is read-only where the browser allows that. Nothing is mounted from the host except the upload and download directories the team configured, if any. The environment holds no credentials, the browser profile starts fresh, and no filesystem is shared with other tools that Claude can call. The TypeScript SDK's browser toolset needs the same setup.